**What can I tune on the advisor tool besides the model?**

*I've got `advisor_20260301` working in the Claude API, so my executor model consults a stronger advisor model. Are there any knobs, or is it only type, name and model?*

Three optional fields are available on the definition of this beta tool: `max_uses`, `max_tokens` and `caching`. The first caps how many times the advisor is consulted per request. The second bounds the advisor's total output, thinking plus text, on each call. The third controls caching of the advisor's own prompt. With all three set, using sample limits:

```json
{
  "type": "advisor_20260301",
  "name": "advisor",
  "model": "claude-opus-5-6",
  "max_uses": 3,
  "max_tokens": 2048,
  "caching": {"type": "ephemeral", "ttl": "5m"}
}
```